Configuring agent identity and filling in `mcp.allowed_hostnames` is necessary for workload authorization grants on a self-hosted Claude Managed Agents server, but it isn't enough. The server must also know which OAuth authorization servers to ask for an agent's access token. Until it does, new vault credentials of type `wag` are not accepted, and calls that use an already stored one fail. Those authorization servers are listed in the file-only setting `agent_identity.wag.authorization_servers`.